**Customers see login words but no login button**

Hannah handles support for a meal-kit company. Several customers report the same thing: they ask Claude about their past deliveries through the company's connector, and the chat tells them to "please sign in," yet there is nothing to click.

The connector relies on lazy authentication, which lets Claude use public tools at once and asks for OAuth sign-in only when a tool needs the person's account. Normally an inline **Connect** button appears at that moment. Sign-in text in the chat instead of that button means the MCP server is returning the wrong response. It is sending a `200` containing a tool error, whose text Claude passes to the model, when it should send a transport-level `401`.

Hannah's ticket to engineering can be specific: refuse unauthenticated protected calls with HTTP `401` and a `WWW-Authenticate` header, before the request reaches the MCP SDK.